`tiktoken` is OpenAI's tokenizer, and it should not be used to count tokens for Claude models. Its estimates are wrong for Claude and come out too low. The accurate alternative is the Claude API's `count_tokens` endpoint (`POST /v1/messages/count_tokens`), called with the ID of the Claude model that will handle inference on the text.